To see how much Claude in Slack is costing your organization and where the month is likely to end, open the Claude Tag section of the Analytics dashboard at `claude.ai/analytics/claude-tag`. Pick a period and you get the total, a projected month-end figure, a split between DMs and channels, a breakdown by kind of work, any promotional credit, and a per-channel breakdown that exports to CSV. Data updates once a day, and amounts shown as billed come after your discount is applied.